`settingsDelivery` is a TypeScript Agent SDK option, available in Agent SDK v0.3.345 or later, that decides how two other options reach Claude Code: the inline `settings` option and the `sandbox` option. `sandbox` takes a `SandboxSettings` value and configures sandbox behavior programmatically. With the default value, `'argv'`, both are passed as a command-line argument. With `'initialize'`, both are sent over stdin, and that value additionally needs Claude Code v2.1.327 or later.

```typescript
const options = {
  sandbox: mySandboxSettings, // a SandboxSettings value
  settingsDelivery: "initialize",
};
```